**Is `{id: claude-sonnet-5-6}` a typo for JSON?**

No. Braces with bare keys are valid input for Anthropic's `ant` CLI, which does not demand strict JSON for structured fields of a Claude API request. The style is called relaxed YAML, and it saves typing double quotes around each key. Strict JSON remains accepted in the same flags. A plain string or number skips the braces altogether, since scalar fields map straight to flags:

```sh
ant messages create --model claude-opus-5-6 --max-tokens 1024 --message '{role: user, content: "Hello"}'
```